One Claude Code subagent can bring another agent back to work, provided its tools include `SendMessage`. Where the results go depends on the target. During an interactive terminal session, they normally return to the subagent that sent the message, which holds off finishing until they arrive. If the target is an agent that the sender reports to, for instance the agent that launched it, the target resumes and its results are not rerouted to the sender.